The upload of a newsroom's fact-checking plugin succeeded, and it appears in the inventory listing, but no reporter can find it. The developer had created it with `POST /v1/organizations/plugins` and done nothing else.

A plugin created through the Claude Enterprise Plugins API starts with no installation settings of its own. These settings determine who can use an organization-owned plugin. Without them, the plugin inherits the default of its marketplace, the container it lives in, and that default is `not_available` (hidden from members) unless someone has set one.

The developer has two fixes. He can give the plugin a setting such as `available` or `auto_install` with `POST /v1/organizations/plugins/{plugin_id}/installation_settings/{target}`, for the organization or one group. He can instead set the marketplace's default installation setting, which plugins without their own organization-wide setting inherit.